**A 400 error from naming a web tool in a Bedrock agent**

A Create Agent request to the Claude Managed Agents beta on Amazon Bedrock (`POST /anthropic/v1/agents`) is refused with status 400 when its tool settings mention a web tool. Look through the `configs` entries in the `tools` array and remove any that name one. Amazon Bedrock lacks support for two tools here, and naming just one of them is enough to cause the failure: they are `web_search` and `web_fetch`.